**Replacing a webhook signing secret in the Claude beta API**

When an organization needs a new signing secret for one of its webhook endpoints, the Claude beta API issues it in a single response and returns it nowhere else. The swap takes effect at once: as soon as the new secret is issued, the old one no longer works. The call that does this is `POST /v1/organizations/webhooks/{webhook_endpoint_id}/regenerate_signing_secret`, named Regenerate Organization Webhook Endpoint Signing Secret, where `{webhook_endpoint_id}` identifies the endpoint whose secret is being replaced.